At a small lender, the customer service manager has a binder of standard procedures and a team that spends its days applying them to one query after another. He would prefer that his people spend time getting to know clients, and he wants evidence that software can follow such procedures through to a resolution.

Anthropic's guide "Building Effective AI Agents" points to Gradient Labs, a company building customer operations agents for financial services. Gradient Labs deployed a customer support agent with Claude that understands customer queries within context and executes standard operating procedures. The guide reports resolution rates of 80-90% and says the agents can handle complex workloads with limited human intervention. The effect it describes for staff matches his goal: employees are able to focus on relationship building and other strategic work.